"Set the context first" is the opening step in Anthropic's workshop "Claude Code, Level 1: From Ticket to Pull Request". It has three parts in order. Attendees clone the repo, which holds a fintech merchant console they have never seen; they have Claude Code map it; and they then set up a CLAUDE.md containing their team's standards.